**Briefing: "Building with Claude on Google Cloud" at Code w/ Claude 2026 San Francisco**

Code w/ Claude is Anthropic's developer conference. Its 2026 San Francisco edition included a session titled "Building with Claude on Google Cloud," presented by Ivan Nardini of Google Cloud. The session was scheduled for May 6, 2026, from 04:05PM to 04:35PM, in San Francisco, USA.

Anthropic's listing billed the session as "A live build from zero to deployed in thirty minutes," a length that matches the half-hour slot. The project announced for the build was a feedback app, described as "spanning five roles and the full software lifecycle." According to the listing, attendees could test the finished app at the end of the session.

The listing also named the tools for the build. The app was to be made using Claude and Google Cloud, alongside three further components:

- subagents
- MCP servers
- custom skills

These details describe the plan as it was billed: the app, its scope and its toolset come from the session description.

A recording of the session is offered on claude.com. Anthropic describes its recordings of the conference as keynotes, demos, and conversations with the teams behind Claude, recorded at Code w/ Claude 2026 San Francisco and ready to replay.